`awsAuthRefresh` and `awsCredentialExport` are the two Claude Code settings keys that handle Bedrock credentials through a command you provide. `awsAuthRefresh` uses your command to refresh expired Bedrock credentials in `.aws`. `awsCredentialExport` uses your command to supply Bedrock credentials as JSON. Either key can go in any settings file: user (`~/.claude/settings.json`), project (`.claude/settings.json`), local (`.claude/settings.local.json`), or the managed settings an organization deploys.